**I deleted the `description` line from my organization webhook config. That wipes the description on Anthropic's side, right?**

It does not. The `anthropic_beta_organization_webhook` resource in the Anthropic Terraform provider has two optional string arguments of this kind: `name`, a short label for the endpoint, and `description`, notes about the endpoint. Removing either one from the configuration leaves its current value in place. To actually clear a value, set it to an empty string:

```terraform
resource "anthropic_beta_organization_webhook" "example_beta_organization_webhook" {
  enabled_events = ["user_profile.enforcement_action_opened"]
  url            = "https://example.com/anthropic-webhooks"
  description    = ""
}
```

The same rule applies to `name`.